A developer who never set a tier on a Claude Messages API request may still find `"priority"` in the response's `usage` object:

```json
{
  "usage": {
    "input_tokens": 410,
    "cache_creation_input_tokens": 0,
    "cache_read_input_tokens": 0,
    "output_tokens": 585,
    "service_tier": "priority"
  }
}
```

The explanation is that the developer's organization holds a capacity commitment, and holders get prioritized service without asking for it. That behavior is the default use of Priority Tier, part of the legacy service tiers feature. It happens only where a commitment exists. New commitments cannot be bought, though existing holders keep using theirs through the contract end date.